**Using a Claude Code plugin straight from its git repository**

A Claude Code plugin that lives in a git repository can reach people even when no marketplace (a JSON catalog of plugins) lists it. New versions do not arrive by themselves on this route: getting the next one means pulling or downloading again. People can clone the repository and load their checkout. If the author attached a `.zip` to a release, they can instead start Claude Code from the shell and point it at that file with the `--plugin-url` flag.